It looked like a local change: an admin at a mapping-software company reconfigured one workspace out of six. The developer-tools lead, who had opted the engineers into sharing Claude Code data with Anthropic, was never consulted, because those engineers use a different workspace.

The change was turning on Enterprise Frontier Safeguards (EFS), and this effect reaches past the workspace. On Claude Platform, EFS turns off Anthropic Human Review, an Anthropic team's review of what safety monitoring finds. Turning off Human Review ends Claude Code data sharing in the Development Partner Program for the whole organization.

An admin should tell whoever owns that sharing before turning on EFS in any workspace, new or existing. A company that offers EFS also keeps customers' traffic in one organization and its internal use of Claude in another. Separate workspaces in one organization aren't enough.